**Q: I heard you can get a working Claude skill built in well under an hour with skill-creator. True?**

Anthropic says so, with conditions attached. Its Complete Guide to Building Skills for Claude states that if you have an MCP server and you know your top 2-3 workflows, you can build and test a functional skill in a single sitting, often in 15-30 minutes. The tool involved is skill-creator, a skill that helps you build and iterate on other skills, available in Claude.ai via the plugin directory or as a download for Claude Code. Note the word "often": 15-30 minutes is what the guide describes as common, and the estimate assumes the MCP server and the workflows are already in hand.